**Checking one Bundle attachment from a shell**

To inspect from the command line how one Bundle is attached to a Slack channel or workspace, set three variables: `BUNDLE_ID` (a `capp_` identifier), `TARGET_ID` (a `btgt_` identifier) and `ANTHROPIC_API_KEY`, which is sent as a Bearer token.

```bash
curl https://api.anthropic.com/v1/organizations/claude_tag/bundles/$BUNDLE_ID/targets/$TARGET_ID \
    -H 'anthropic-version: 2026-10-21' \
    -H 'anthropic-beta: experimental-claude-tag-2026-10-21' \
    -H "Authorization: Bearer $ANTHROPIC_API_KEY"
```

This command invokes the Claude API's Get Bundle Target endpoint, which belongs to the beta Claude Tag API.